**Claude Desktop policy and Claude Code managed settings**

The Claude Desktop policy, which a device management tool installs as a macOS configuration profile or as Windows registry values, is separate from Claude Code's managed settings. Both matter for Cowork in Claude Desktop, because Cowork runs Claude Code on the member's computer and Claude Code's managed settings therefore apply to Cowork tasks too. An administrator preparing Cowork (local mode) for the HIPAA configuration works with two distinct sets of settings.